**Q: During our Ping rollout several employees ended up in free personal Claude accounts instead of our org. Is there a switch to stop that happening again?**

Yes. Enable "Restrict organization creation" in your organization's Identity and access settings. In Claude Enterprise plans and Console organizations that use SCIM provisioning, a person whose SSO email doesn't match their SCIM-provisioned email can bypass the organization entirely and land on a free personal account when organization creation is not restricted. Turning the setting on prevents future occurrences. The mismatch itself still has to be fixed in your PingOne or PingFederate attribute mappings, and free accounts that were already created have to be removed by contacting Claude's Support team.